Banking, insurance, luxury hospitality, telco, cruise, and education are the client sectors of a Milan-headquartered data and AI firm that Anthropic profiles as a Claude Agent SDK customer. That firm is JAKALA, which counts more than 3,600 people in 30+ countries. The case study, titled "JAKALA brings production AI agents to enterprise clients across Europe with Claude," classifies it as a large professional-services company in EMEA.